The date parser in a parking-garage support bot's alert service throws on `2026-11-20T09:14:07.482913Z`, because it was written for whole seconds. The same service plots that value on a chart labeled "time of failure."

Both problems concern `created_at` in organization webhook events, a beta feature of the Claude API. In `external_key.*` events (customer-managed encryption keys) and `external_storage.*` events (customer-owned storage buckets), the value can include fractional seconds, so the parser has to accept them.

The chart label is also wrong. `created_at` records when Anthropic first tried to send the event. It isn't the moment a key failed or recovered, and it isn't the time a bucket's daily check ran. A label such as "first delivery attempt" is accurate.

```json
{
  "type": "event",
  "id": "whe_8c1d5e2a9f4b7036d1e8a5c2f9b40d73",
  "created_at": "2026-11-20T09:14:07.482913Z",
  "data": {
    "type": "external_key.failed",
    "id": "ekey_011CZkZFr7KpXc4nMgSvQh3w",
    "organization_id": "org_011CZkZBj9RsYd3wNcHvKq6t"
  }
}
```